The earliest spot where a new Claude API request departs from the previous one is the information you want after a prompt cache miss. The API finds it by building a fingerprint of the incoming request and checking it against the fingerprint it stored earlier, then describing that first divergence in a `diagnostics` object on the response. This cache diagnostics comparison runs when the request names the earlier response's `id` in `diagnostics.previous_message_id`.